Collecting every item from a Claude Managed Agents (beta) list over plain HTTP means feeding each response into the following request. On most list endpoints the response carries a cursor, an opaque value that points at the next batch, and the client returns it in the `page` query parameter. Batch size is bounded by `limit`. The loop ends once the cursor comes back `null`, and the field to watch for that is `next_page`.

```
GET /v1/sessions?limit=20&page=<next_page value>
```